Inference hooks route a Claude Enterprise organization's governed prompts to its AI security server for an allow or deny verdict, and their most common deployment is data loss prevention (DLP). In that setup, the server forwards the transcript to a DLP scanner and denies prompts that carry regulated or classified material. File checks, which are in beta, add another use: allowing or denying an uploaded file by its Microsoft Purview sensitivity labels (MIP labels). This works without turning on **Send file content**, the setting that sends the whole file.